**Q: Writing the filter for mid-stream handovers. One rule for all tool calls before the switch, or two?**

Two. After a refusal partway through a stream in the Claude API's server-side fallback (beta), look at what precedes the last `fallback` block, which marks the final change of model.

A `tool_use` block there is a call to one of your client tools. Leave it out of the assistant turn, and don't send a `tool_result` for it.

A `server_tool_use` block there depends on its result. If the result is present, send both back. If there is no result, leave the call out.

Tool calls of either kind that come after the last `fallback` block are kept, like every other block in that position.